# Code review: a Claude Code `spellcheck` block that has no effect

A pull request adds this block to a project's `.claude/settings.json`, aiming to give the team British English spell checking in Claude Code's prompt input:

```json
{
  "spellcheck": {
    "enabled": true,
    "checker": "hunspell",
    "language": "/usr/share/dicts/en_GB",
    "color": "bright sunshine"
  }
}
```

**Location.** Claude Code ignores `spellcheck` in a project's `.claude/settings.json`, and moving it to `.claude/settings.local.json` changes nothing, because that file is ignored for this setting too. The three places Claude Code reads are user settings (`~/.claude/settings.json`), a file passed with `--settings`, and managed settings.

**`language`.** The field expects a dictionary name in the checker's own form, such as `en_GB`. A value that isn't a plain dictionary name, such as a path or a name with spaces, is ignored, and the checker then uses its default dictionary. Even in the right file, this path would not select the British dictionary.

**`color`.** This field sets the underline color. It accepts a color name such as `yellow`, or a `#rrggbb`, `#rgb`, `rgb(r,g,b)`, `ansi256(n)`, or `ansi:<name>` value. For a value it doesn't recognize, Claude Code uses your theme's error color, which is also the default.

**`checker`.** No change is needed. The accepted values are `aspell`, `hunspell`, and `ispell`, and the named program must be installed and on the `PATH`.

**Requested change.** Remove the block from the repository and put this version in one of the three supported places. It runs hunspell with its `en_GB` dictionary and underlines words in yellow:

```json
{
  "spellcheck": {
    "enabled": true,
    "checker": "hunspell",
    "language": "en_GB",
    "color": "yellow"
  }
}
```